`TF_LOG_PROVIDER=DEBUG` turns on logging of every request and response in the Anthropic Terraform provider. Set it on the command that you want to inspect:

```bash
TF_LOG_PROVIDER=DEBUG terraform apply 2> provider.log
```

This example runs an apply and sends the log to a file named `provider.log`. Check that file for secrets before you share it.